Brevity caps trade reply length for money. A cap of this kind is a line in a Claude prompt that limits how much Claude writes, and the saving exists because the replies become shorter. That makes it a tradeoff against reply quality, not a free win, and the person who owns the product should be told so. When the result is presented, the change in median reply length is reported next to the cost saving so that both sides can be weighed.